**I've heard the CB Insights plugin for Claude covers more than 11 million companies. Is that right, and what else is behind it?**

That matches what CB Insights' listing in the Claude marketplace claims: it cites "11M+ double-validated company profiles." The same listing names several other resources that the plugin draws on. These are coverage of recent equity deals, which the listing describes as "leading," along with proprietary taxonomies, unique scores, hidden signals and over 20 years of technology research. The figures and descriptions are the listing's own. Their stated purpose is to help users identify and analyze relevant, high-potential companies ahead of their competition.